**Q: What's the order of operations for provisioning our developers into Claude Enterprise with SCIM?**

SCIM syncs users from your identity provider (IdP). The identity team works in this order:

1. Create or repurpose IdP groups, map them to the Claude Enterprise organization, and enable group mappings so seats are assigned automatically.
2. Verify that enough seats are purchased. Users without an available seat are set to "Unassigned" status.
3. Confirm that Claude Code is enabled for the organization in admin settings. If features are scoped with custom roles or groups, confirm that developer groups are granted access.
4. Go to Organization settings → Organization and access, find Directory sync (SCIM), and click "Sync". A big sync may be slow.
5. Check Organization settings → Organization and access to confirm that users landed on the correct seat type.